To follow the tool calls of a single work item in a trace, a team running Claude Managed Agents on self-hosted infrastructure instruments the worker, because the API produces no OpenTelemetry spans for tools executed in that sandbox. The team registers a tracer provider in the process that runs the Python, TypeScript or Go SDK environment worker and makes sure the tracing backend is reachable from the sandbox. The worker then emits the tool spans, grouped per work item under one span named `anthropic.environment.work`.